Discarding one of two near-identical records from a Claude Enterprise Compliance API export can lose content. The overlap arises when a chat in the unified Claude experience continues in a cloud session: that session is listed among remote sessions as `cowork_remote`, while most of the same work is also in the chat. Either copy may include material missing from the other, so both should be retained. To fetch the chat itself, cloud portion included, use the chat endpoints, namely Get chat messages.